# Timeline of an example screen share in the Zoom Video SDK for Web

This sequence arranges calls from the partner-built Zoom plugin's screen-share guide into one possible session. Each participant works through `stream`, the media stream from `client.getMediaStream()`.

**Before sharing.** The host opens sharing to everyone with `await stream.lockShare(false)`. The method is host-only, and passing `true` would let only the host share.

**The click.** A participant presses a share button. In the guide's React `ScreenShare` component, the handler makes a canvas with `document.createElement('canvas')`, passes it to `stream.startShareScreen(canvas)` and sets `isSharing` to true. That component passes no options. An application that wants system or tab audio adds one, and browsers require a user gesture for sharing audio.

```javascript
await stream.startShareScreen(canvas, {
  audio: true,
});
```

**During the share.** The quality of the shared video can be updated, for example to 720p.

```javascript
await stream.updateSharedVideoQuality(VideoQuality.Video_720P);
```

**A capture.** Calling `await stream.screenshotShareView()` takes a screenshot of the active share and returns a blob. Passing the blob to `URL.createObjectURL(blob)` yields a URL, and setting it as the `src` of an `img` element displays the picture.

**The end.** A share can finish in two ways. The participant may stop voluntarily, in which case the React component calls `stream.stopShareScreen()` and sets `isSharing` to false. The participant may instead be forced to stop, which the host can do. The `passively-stop-share` event then fires, and the component resets `isSharing` to false in its listener.